"Steering Claude Code: when to use CLAUDE.md, skills, hooks, and subagents" is an Anthropic article dated June 18, 2026. It names seven methods for instructing Claude Code's behavior: CLAUDE.md files, rules, skills, subagents, hooks, output styles, and appending the system prompt. According to the article, each method controls three things: when an instruction loads into context, whether it persists through long sessions (its compaction behavior), and how much authority it carries.